**Q: We're about to let `/claude-api hillclimb` run rounds unattended. For our security review, which control is the real boundary: the harness hash or something else?**

It is the allowlist entry. When the Claude API skill's hillclimb loop allowlists the eval runner command so that rounds can execute unattended, that entry is the security boundary. The harness-integrity sha, which the user records by running `runner-scaffold.mjs` with `--approve-harness`, is only a change detector. It notices edits to the files it digests: the runner, any lockfile beside it or in the directory it is run from, and the paths in `_state.json.harness_paths`. It has no view of `node_modules/` or of unlisted files. Put your review effort into the allowlisted command and don't count the sha as a security control.